An IT helpdesk team's ticket router, built on the Claude API, scores almost perfectly in testing. A colleague then spots that the worked examples in the prompt were pasted from the same file that holds the test answers.

This is label leakage: the expected answer, or a near-paraphrase of it, appears somewhere the model can see. It is common in few-shot setups, where example inputs and outputs are placed in the prompt, when those examples were copy-pasted from the golden set of reference cases.

Auditing an eval for leakage means looking in every visible place: the prompt, the few-shot examples, the system message, tool descriptions, and any file the agent can read. For each sampled ticket, the team searches those places for the expected answer and also reads them for reworded versions, since a near-paraphrase counts as a leak.